`BetaContextManagementConfig` configures context editing, a beta feature, in the Claude C# SDK. It is assigned to `ContextManagement` on a `client.Beta.Messages.*` request and holds a list of `Edits`:

```csharp
Betas = ["context-management-2025-06-27"],
ContextManagement = new BetaContextManagementConfig
{
    Edits = [new BetaClearToolUses20250919Edit
    {
        Trigger = new BetaInputTokensTrigger(30000),
        Keep = new BetaToolUsesKeep(3),
        ClearAtLeast = new BetaInputTokensClearAtLeast(5000)
    }]
}
```

All three settings on the edit, `Trigger`, `Keep` and `ClearAtLeast`, are optional, so any of them can be left out.